**What arrives with each PDF reference**

Hana is a product designer sketching a source panel for a museum's exhibit assistant. The assistant sends catalog PDFs to Claude on Google Cloud's Vertex AI, and before drawing the panel she needs to know what information she will have for each reference.

The answer comes from Claude's citations feature, enabled by adding a `title` and `"citations": { "enabled": True }` to each document block in the Python request. Every citation for a PDF contains five fields:

- `cited_text`: the exact text Claude is referencing from the document
- `document_index`: which document, if several were provided
- `document_title`: the title assigned to the document
- `start_page_number`: where the cited text begins
- `end_page_number`: where the cited text ends

Hana can therefore design a card with a quotation, a catalog name and a page range. Plain text documents differ: they return character positions rather than pages.